**I've been using Claude Mythos Preview with adaptive thinking on the Claude API. I assume it carries over to Google-managed Google Cloud or Microsoft Foundry, since they have Mythos models?**

That assumption doesn't hold. Claude Mythos Preview supports adaptive thinking (Claude setting its own amount of reasoning per request) on the Claude API, but it is absent from the adaptive thinking model lists for Claude Models on Google Cloud (Google managed), Microsoft Foundry (hosted on Anthropic) and Microsoft Foundry (hosted on Azure).

The Mythos models that do appear are Claude Mythos 5.2, Mythos 5.1 and Mythos 5. They are listed through the Messages API on Google-managed Google Cloud and on Foundry hosted on Anthropic. Foundry hosted on Azure lists no Mythos model for adaptive thinking at all.